**Beginner question! When several agents share one Claude Managed Agents session, is their activity all mashed together, or can I follow just one of them?**

You can follow one. In a multiagent session, where the session's agent hands work to other agents, each agent works in its own session thread.

Four operations are available on session threads: list, stream, interrupt and archive. Say a session has one agent researching and another writing. You list the threads to see which exist, then stream the researcher's thread to watch that agent's work. Interrupt and archive apply to threads as well, for when you want to cut in on one or put it away.